When a student studying for the bar says "practice essay", "MBE questions" or "bar prep", the Law Student plugin from the Claude marketplace has a skill meant for that moment. It aims its questions at two things, the jurisdiction whose bar the student is taking and the subjects where the student is weak, and it offers either essays or Multistate Bar Examination (MBE) questions. Misses are tracked so that the skill can return to patterns. Its name is `bar-prep-questions`.